The Hybrid Approach of FORMS.md, the form guide in the pdf skill of Anthropic's anthropics/skills repository, requires a conversion for every field that was estimated visually. Such fields are measured in pixels on a page image, and their image coordinates must be turned into PDF coordinates by scaling each axis:

```
pdf_x = image_x * (pdf_width / image_width)
pdf_y = image_y * (pdf_height / image_height)
```

Fields that came from structure extraction already use `pdf_width`/`pdf_height`, so the formulas are for the visually located ones.